What a request carries decides how it should be labeled. When it holds the entire conversation along with `system` and `tools`, it is setting up server-side state, and the matching value is `{"type": "create"}`. When it holds nothing but the messages that came after the last response, it is building on that state, and the value also needs the earlier response's `id`:

```json
{"type": "continue", "previous_message_id": "<previous id>"}
```

These are the two forms of the `thread` parameter, which drives message threads, a beta feature of the Claude Messages API.